**Error handling in a Python MCP server: what does Anthropic's mcp-builder checklist expect?**

Two things are required, one about coverage and one about wording. On coverage, the quality checklist in the mcp-builder skill's Python MCP guide says error handling must be implemented for all external calls. On wording, the error messages must be "clear, actionable, and educational." A related item under Strategic Design says error messages should guide agents toward correct usage, which shows who the intended reader is. The guide's best practices add some detail on technique: use specific exception types such as `httpx.HTTPStatusError` rather than the generic `Exception`, and centralize error handling logic in utility functions.